One AWS invoice, counted against existing AWS commitments, is how customers pay when they use the Claude Platform through AWS. Authentication in this arrangement is handled by AWS IAM, while CloudTrail is the tool for auditing. Anthropic's name for this generally available way of using the Claude Platform is Claude Platform on AWS.